**The `x-should-retry: false` header in Claude Code**

`x-should-retry: false` is a response header that marks a response as not retryable. When `CLAUDE_CODE_RETRY_WATCHDOG` is set, the variable that keeps unattended sessions retrying capacity errors, Claude Code v2.1.311 or later honors the header on a `429` or `529` and stops retrying the request, provided the request is outside fast mode. One exception applies: if the API couldn't check your usage credits, Claude Code retries the request anyway.